**Q: Ran `/branch` in Claude Code, immediately went to restore code with `/rewind`, and got told the backups are still being copied. Did I break the new session?**

Nothing broke, and the message says so:

```
The file backups are still being copied. Nothing was changed. Try again in a moment.
```

This is a timing issue. When you restore code soon after `/branch`, Claude Code can still be copying the file backups over to the new session, so it makes no changes to your files. Wait a moment, run `/rewind` again, and select the same point you picked the first time.